A new hire at a logistics firm inherits a repository with years of history and needs to find where shipping rates are calculated before she can change anything. She wants help both locating code and making sense of it. Sourcegraph works on this kind of problem. It is a code intelligence company that builds tools for developers to search and navigate code across an entire codebase. In 2023, Sourcegraph introduced Cody, an artificial intelligence (AI) coding assistant designed to help developers write and understand code faster. The two offerings match her two needs: Sourcegraph's search and navigation tools cover finding code across the whole codebase, and Cody is aimed at understanding that code and writing new code more quickly. Anthropic's customer case study on Sourcegraph describes the company and Cody in these terms.